Log entry IDs and document citations belong in the investigation memo and are kept out of the version that goes to HR. Four kinds of legal content are also withheld from that version: an attorney's mental impressions, the assessment of legal exposure, the methodology used to judge credibility, and analysis of privilege. These are Claude's instructions for the HR summary in the internal-investigation skill, part of the employment-legal plugin in Anthropic's claude-for-legal repository.